A cost query to the Claude API's beta endpoint `/v1/organizations/analytics/cost` that begins at `2026-09-01T10:45:00Z` with no `time_bucket_width` returns rows whose period opens at `2026-09-01T10:00:00Z`, because the requested start is rounded down to the hour. With a time-bucket width set, each row instead opens at the beginning of its own bucket. Either way, that inclusive opening moment is returned as an RFC 3339 UTC timestamp in the row's `starting_at` field.